**If I see the "memory store deleted" event in the Claude Compliance API, is all the content gone at that moment?**

Not necessarily. The `platform_memory_store_deleted` activity, returned by `GET /v1/compliance/activities` as a `PlatformMemoryStoreDeleted` object, records that an agent memory store was deleted. For very large stores, though, removal of the memory content may complete asynchronously, so the event alone doesn't prove that every memory has been removed yet. The entry identifies the deleted store with the required `memory_store_id`, and it can carry an optional, nullable `workspace_id`.

```
GET /v1/compliance/activities?activity_types[]=platform_memory_store_deleted
```